**Q: I believe you can install the anthropics/skills plugins in Claude Code with a single command each, without stepping through the browse menu. True?**

That's true. The README of Anthropic's anthropics/skills repository gives direct installation as an alternative to selecting `Browse and install plugins` and working through the menu. After registering the repository as a plugin marketplace, you can install either plugin with its own command in Claude Code:

```
/plugin marketplace add anthropics/skills
/plugin install document-skills@anthropic-agent-skills
/plugin install example-skills@anthropic-agent-skills
```

The first line registers the marketplace. The second installs the `document-skills` plugin, and the third installs the `example-skills` plugin. Both install commands end in `@anthropic-agent-skills`, the same name that appears in the browse menu.